An operations engineer at a training firm will be saving audio from many Zoom sessions. He needs to know what each file will be called and at what point it gets closed.

Both are settled in the audio recording example from the RTMS skill of the Zoom plugin (anthropics/knowledge-work-plugins). The name comes from `payload.rtms_stream_id`, the stream ID in the payload of the webhook that announces the stream's start. The example opens a write stream with Node's `fs.createWriteStream` at `recordings/${streamId}.pcm` and writes PCM audio into it as chunks arrive. The file is closed in the `client.onLeave` callback, which calls `audioStream.end()` and logs the path.

```javascript
const streamId = payload.rtms_stream_id;
const audioStream = fs.createWriteStream(`recordings/${streamId}.pcm`);

client.onLeave(() => {
  audioStream.end();
  console.log(`Recording saved: recordings/${streamId}.pcm`);
});
```

To find a session's audio later, he looks in `recordings/` for its stream ID followed by `.pcm`.